A university student in her second year of Arabic can read a verse of the Quran aloud but gets stuck on one word. She wants to know what it means alone, which root it comes from, how it works in the sentence, and where else it appears.

Quran.ai, a plugin in the Claude marketplace, offers what its listing calls "deep Quranic language analysis." The listing names four parts, and each lines up with one of her questions. Word-by-word meaning covers the sense of the single word. Root morphology deals with the root and the form built from it. Grammar covers the word's role in the sentence. Concordance, an index of the places where a word occurs, answers where else it turns up. The listing says this analysis comes directly from the canonical sources of quran.com and quran.org.